An engineering manager has taken over a team building agents on Claude. He wants one place to see who holds which keys, what the team is spending, and where new prompts get tried out.

The Claude Platform page describes a "command center" with analytics and controls built in, organized in four areas:

- Build: prototype prompts, upload skills and files, and configure agents.
- Deploy: run agents on hosted environments with vaults and memory.
- Monitor: track usage, cost, caching, and rate limits by model and by API key.
- Manage: control API keys, members, token limits, and security per workspace.

His spending question falls under Monitor, which breaks figures down by model and by API key. His question about keys and people falls under Manage, where controls apply per workspace. Prompt experiments belong to Build.